`claude_project_tag_key_values_updated` is an activity type in the Compliance API feed (`GET /v1/compliance/activities`). It records a change to the list of values that a tag key for Claude projects accepts: values were added to the list, put back on it, or archived from it. The key whose list changed is named by `claude_project_tag_key_id`, a tagged ID such as "tkey_01Ab...". Three numbers describe the change: `added_count` for values added, `archived_count` for values archived, and `unarchived_count` for archived values put back on the list.